**Does the host have an OIDC identity provider?**

One question picks the install path for a Docker Compose MCP tunnel on Claude Platform, where tunnels are in research preview. If the machine has no OIDC identity provider, the manual flow is the path to take. If it has one, such as SPIFFE or a cloud VM's metadata server, the setup component can obtain the tunnel token, create the CA and server certificate, and register the CA with Anthropic using Workload Identity Federation. That second path is programmatic access, the recommended choice for Tunnels API authentication.